**Q: Any working code for MCP issuer validation I can study?**

Yes, in two SDKs. SEP-2468, the Model Context Protocol (MCP) proposal created 2026-03-25 that covers validating the `iss` (issuer) parameter in authorization responses, lists these reference implementations:

- Go SDK: [modelcontextprotocol/go-sdk#859](https://github.com/modelcontextprotocol/go-sdk/pull/859)
- TypeScript SDK: [modelcontextprotocol/typescript-sdk#1957](https://github.com/modelcontextprotocol/typescript-sdk/pull/1957)

Each pull request records the expected issuer before the redirect and compares whatever `iss` comes back against it. A missing `iss` is rejected only if the authorization server advertises support. SEP-2468 is Final and doesn't reflect later protocol changes, so check the current MCP specification for authoritative requirements.